# Rollout checklist for Owners: Claude Code cloud sessions on Team and Enterprise

Cloud sessions let members run Claude Code on a cloud VM from a browser or phone and review the branch it pushes to GitHub. An Owner of the Claude organization can work through the items below before announcing the feature.

- [ ] **Confirm eligibility.** The Team plan includes cloud sessions, as do Pro, Max, and Ultra. On Enterprise, a user needs a seat that includes Claude Code, so check seats first.

- [ ] **Turn on the GitHub connector.** It lives at **Organization settings > Connectors**. On Team and Enterprise, members cannot connect github.com in the browser until it is on. Anyone who tried earlier should reload claude.ai/code.

- [ ] **Explain how usage is counted.** The cloud VM carries no separate charge. Each session does count toward the plan's usage limits, alongside the rest of a member's Claude and Claude Code usage, and that includes each of several sessions run in parallel.

- [ ] **Tell members about linked accounts.** When a member connects GitHub in the browser, Claude can also link the GitHub accounts that member owns to the Claude organization, provided those accounts have the Claude GitHub App installed. On Team and Enterprise plans, Owners can see the linked accounts, and a member's personal GitHub account can be among them.

A short announcement might read: "Cloud sessions are ready. Sign in at claude.ai/code and approve the GitHub authorization, which you only do once. Sessions count toward your usage limits. If the Claude GitHub App is installed on a GitHub account you own, including a personal one, that account may be linked and visible to our Owners."